**Turning a document into lists of numbers**

Before a document can be searched by semantic similarity to supply context for Claude, its text has to become numbers that can be compared. That takes two moves in a fixed order. The document is first divided into manageable portions, and an embedding model then converts every portion into its own list of numbers. The portions are called chunks and the lists are called embeddings. Producing them is the job of the first two steps of a retrieval-augmented generation (RAG) pipeline, as taught in Claude Academy's "Building with the Claude API" course.